**`GET /v1/organizations/rbac_groups` and the scopes around it**

`GET /v1/organizations/rbac_groups` is where a Claude Enterprise administrator finds a pilot group's ID before a plugin rollout, and it needs the `read:rbac_groups` scope. The Plugins API calls that follow, which change installation settings, need `write:plugins`. That scope acts only on the organization in which its key was created. An enterprise with several linked organizations has two choices: one key with both scopes, created in the organization holding the plugin, or a second key created there for the setting changes.